**Are unsupported fields silently ignored?**

*My understanding is that an API just skips parameters a model can't use. Why would a Swift wrapper track per-model features?*

That assumption doesn't hold here: sending a Claude model a request field it rejects is a hard error. Claude for Foundation Models, the beta Swift package for Apple's Foundation Models framework on OS 27, therefore decides which fields to send from the capabilities that each `ClaudeModel` declares. There are five kinds: sampling parameters, effort levels, adaptive thinking, structured output and image input.

With a compiled-in constant you have nothing to declare, because it already carries the right capabilities:

```swift
ClaudeLanguageModel(name: .opus5_5, auth: auth)
```

Only a model ID without a constant requires you to state the capabilities yourself.